**Non-coder here: can I check on our EFS bucket without touching the API?**

*I manage the team, and I just want to glance at something in a browser now and then.*

Yes, the Claude Console shows it. Open the Data retention page at https://platform.claude.com/data-controls/retention, select **Organization** at the top, and look under **Storage destinations**. Each customer-owned bucket for Enterprise Frontier Safeguards (EFS, in beta) appears there with a status such as **Active** or **Failed last check**.

A glance can miss a real problem, though. Anthropic's check runs once a day, and an inconclusive check leaves the status as it was, even if the bucket has stopped working. For Amazon S3, ask an engineer to confirm that new objects land under `slab/` or `safeguards-data/slab/` while requests are sent.